**Refusal fallback and Claude Opus 5.6 reasoning**

A refusal fallback retries a refused request on another model. When the conversation started on Claude Opus 5.6, the fallback model works without Claude Opus 5.6's reasoning, which carries over to no other model. A rollback to an earlier model has the same effect. In both cases, continue sending the full history through the Messages API. Thinking blocks that the current model can't read are dropped by the API and not billed, and Claude Opus 5.6 can read its own blocks again once the conversation returns to it.